Customer data infrastructure and omnichannel integration are two dimensions of the AI readiness matrix in Anthropic's Enterprise AI Transformation Guide for Retail. Customer data infrastructure scores 1-2 when data is fragmented across point-of-sale (POS), e-commerce and loyalty systems with no unified view, 3-4 when a customer data platform (CDP) is implemented with basic segmentation, and 5-6 for real-time unified profiles with automated privacy controls. Omnichannel integration moves from channels that operate independently (1-2), to shared inventory visibility with some data flows (3-4), to a seamless customer experience across all touchpoints (5-6).